Claude Platform release notes are ordered with the most recent entry at the top and cover the Claude API, the client SDKs, and the Claude Console. Two other Anthropic products keep their histories elsewhere. Changes to Claude Apps are published in the Claude Help Center, and changes to Claude Code are tracked in the CHANGELOG.md file of the `anthropics/claude-code` repository on GitHub.